Requests like "write a LinkedIn post", "create a pitch deck", "draft a proposal" and "write an email" all ask for new content, and a company with brand guidelines wants those guidelines applied while the content is being made. Within Brand Voice, a plugin in the Claude marketplace, the skill intended for such requests is called brand-voice-enforcement.